**The settings `env` block as a fix for `No LLM gateway`**

The `env` block of a Claude Code settings file can give a background session the gateway it is missing. This fix for `No LLM gateway` applies when you used agent view (research preview) in a project whose settings set the gateway. Put `ANTHROPIC_BASE_URL` and its credential in the `env` block of `~/.claude/settings.json`, or of `.claude/settings.local.json` in the session's own project. A respawned session reads both files. Then run `claude respawn <id>` in your shell, from any directory, to restart the session on the gateway.